**I'm writing my own accumulator for Managed Agents streamed text. Could I get a second start signal for one message, or a late fragment after the full message lands?**

Neither happens on a single connection. With live previews in Claude Managed Agents, `event_start` announces an upcoming event, `event_delta` events carry its incremental text, and the buffered event (such as `agent.message`) holds the complete record. A connection emits at most one `event_start` per `event_id`, and the buffered event is the last thing it delivers for that `id`.

The accumulate-and-reconcile pattern depends on this ordering. Create an empty buffer at `event_start`, append text on each delta, and discard the buffer once the buffered event with the matching `id` shows up. Keep one accumulator instance per connection, since the guarantee is stated per connection.